**Keeping auto mode after upgrading to 0.3.302**

An application on a third-party provider, or one running with telemetry off, may find that its sessions stopped opening in auto mode after an upgrade of the TypeScript Claude Agent SDK. Release 0.3.286 had let such sessions start in auto mode when no mode was given. Release 0.3.302 moved them, along with sessions on a fresh install, to `default` mode. The setting responsible is an omitted `permissionMode`, and passing `permissionMode: 'auto'` keeps auto mode in all three cases.